**One column isn't enough for the access sheet**

The engineering manager of a film-subtitling tool tracks her team's Claude API access in a spreadsheet with a single "role" column. It breaks down as soon as one engineer works on both the subtitle generator and an experimental dubbing prototype, each kept in its own workspace (a subdivision of the organization in which requests run).

A Claude Console organization records roles at two levels. Each member has exactly one organization role, such as admin or developer. The same member also has a role in each workspace they can use.

Her sheet therefore needs one column for the organization role and one further column per workspace. The engineer on both efforts has three entries: one organization role, a role in the subtitling workspace, and a role in the dubbing workspace.